**Questions and answers: the top of an `ip-clause-review` memo**

*What earns a flag at the top of the memo?*
Anthropic's `ip-clause-review` skill, in the claude-for-legal `ip-legal` plugin, checks an IP assignment for present-tense wording, scope, a moral rights waiver, a further assurances clause, and the carveout for pre-existing IP. Any one that is weak or missing is to be flagged at the top with 🔴 or 🟠 severity and a specific redline.

*What does that flag contain?*
The "⚠️ ASSIGNMENT GAP" template identifies the contract provision and the specific issue, then gives the risk, a proposed redline and an escalation line. Its risk text reads: "This is the kind of gap that surfaces in M&A diligence years later. The counterparty (or a successor) may have residual rights in work product we thought we owned." Escalation goes to the approver named in the practice profile, `~/.claude/plugins/config/claude-for-legal/ip-legal/CLAUDE.md`.

*Can a well-drafted assignment still deliver less than expected?*
It can, because an assignment conveys only rights that exist. The skill points to *Thaler v. Perlmutter* and the Copyright Office's 2023 AI registration guidance, which in its reading suggest that AI-generated works with no human authorship may not be copyrightable. It adds that the boundaries are unclear and still evolving. Where a contractor uses AI for substantial portions of the deliverables, copyright in those portions is uncertain.

*Does AI use affect patents too?*
The skill states that a patent filed with incorrect inventorship is unenforceable, and that inventorship is unsettled if a consultant's AI tools contribute to an inventive concept. For patent assignment provisions covering potentially patentable work product, it looks for an AI-use representation, a process for determining inventorship where AI contributed, and a duty to disclose AI use in the inventive process. Absent those, it recommends an AI-use representation and an inventorship protocol.